Both `stop_reason.type` and `stop_details.type` can signal a refusal in Claude Managed Agents, and the rule joins them with "or". If either field on the `session.status_idle` event is `refusal`, the turn was refused. The two won't always agree, because either can be the only sign. This Python function takes the event as a dictionary and allows for `stop_details` being `null`, which it is on turns that weren't refused:

```python
def turn_was_refused(event: dict) -> bool:
    reason = event.get("stop_reason") or {}
    details = event.get("stop_details") or {}
    return reason.get("type") == "refusal" or details.get("type") == "refusal"
```